**Q: I manage Windows desktops running Claude Desktop on 3P. Our drive mappings are in place before the sandbox comes up, yet shell commands still can't reach a project folder that's under a DFS link. Is there a startup order that fixes this?**

No startup order changes it. In Claude Desktop on third-party (3P) on Windows, an attached network folder below a DFS link is always available to file tools only, and shell commands cannot reach it. Other mapped drives differ: the sandbox VM mounts them when they were mapped and reachable at sandbox start, so both kinds of tool work there.

When users need a script or build to run against files below a DFS link, have them copy those files to a local folder first.